**Data retention page is open in the Claude Console, but no "Encryption keys" section. What am I missing?**

Check the dropdown menu at the top of the page and select **Organization**. That is the fix when the section isn't showing.

On Claude Platform, customer-managed encryption keys (CMEK), such as a Google Cloud KMS key, are managed in the **Encryption keys** section of the Data retention page. The direct address is:

```text
https://platform.claude.com/data-controls/retention#encryption-keys
```

From that section you add a key and verify it. Setup also has prerequisites in Claude: CMEK must be turned on for your organization, and you need to be an Organization Admin on Claude Platform.